**I assumed offering Enterprise Frontier Safeguards to our customers had left beta on Anthropic's own API and was only beta on the clouds. Is that right?**

No. Enterprise Frontier Safeguards (EFS) for customer traffic, which lets a company serving Claude keep its eligible customers' safety data in a bucket held by the company or the customer, is marked Beta on the Messages API on all five listed platforms. The Claude API is one of the five. The other four are Claude Models on Google Cloud (Anthropic managed), Amazon Bedrock (bedrock-runtime), Claude Platform on AWS, and Claude Models on Google Cloud (Google managed). Choosing a different one of these platforms can change which models are covered, but it won't get you out of beta.